Checking whether a claim in an AI answer rests on real research is possible when the answer shows where it came from. In Claude, responses that carry verifiable citations, links by DOI (digital object identifier) and full metadata for each peer-reviewed source are produced with Wiley's Scholar Gateway connector, currently in Beta and limited to Wiley content. This traceability helps researchers hold their AI-assisted work to professional research standards.